**Missing block or empty block**

A parser for Claude Messages API responses may find an empty thinking block or none at all, and the two cases have different causes. Empty reasoning and progress update blocks come from setting `thinking.display` to `"omitted"`. A missing block means that Claude skipped thinking, which adaptive thinking (`thinking: {"type": "adaptive"}`) permits on a model such as Claude Sonnet 4.6, since Claude determines whether to think. In that case no value of `thinking.display` makes a block appear.